A beekeeping app running on `claude-opus-5-6` keeps hive inspection logs in the folder where Claude saves its notes, next to snapshots like `hive3.png`. The handler crashes when asked to open a photo as text, and it also receives repeated requests for slices of one very long log.

Both patterns follow from the memory tool's description, which tells Claude two things about the `view` command. It displays image files with the extensions `.jpg`, `.jpeg` and `.png`, and it truncates the text view of files longer than 16,000 characters.

The client-side handler should therefore expect `view` calls on image paths, and follow-up ranged views of long files. A ranged view uses the optional `view_range` field, where `-1` means the end of the file:

```json
{
  "command": "view",
  "path": "/memories/inspections.txt",
  "view_range": [250, -1]
}
```